# Request limits for tenant usage keys in Claude for Government

A tenant usage key lets a script read usage and estimated cost across the organizations in a Claude for Government tenant through the Analytics API, either as one total or split by organization. Tenant usage keys are in beta. Two kinds of limit shape how a script uses them: how fast it sends requests, and how many organizations a request covers.

## Pace

A tenant may send at most six requests per minute, and at most two at the same time. The six requests are counted across the tenant's usage keys, so creating a second key doesn't double the allowance. Two teams with separate tenant usage keys share the same limit.

Pagination counts too. Each page of results takes one request, which means that a report spanning four pages uses four of the six requests in a minute. A request over the rate limit returns a 429 error.

## Breadth

A request that covers more than 500 organizations returns a 400 error with the code `too_many_organizations`. The way around it is the `organization_ids[]` parameter, which reads only the organizations that you name and accepts up to 100 of them. To find IDs, open the **Organizations** page in the tenant admin portal, which shows the ID of each active organization.

## How the limits combine

Consider a tenant with 600 active organizations. Reading all of them takes six batches of 100 IDs. If every batch fits on one page, those six requests use a full minute's allowance, and no more than two may run at once. Any batch that needs further pages pushes the job into the following minute.

An organization that you don't name in `organization_ids[]`, such as one created later, is left out of the response without an error, so the batches need updating as the tenant grows.